To look up a Workspace from a terminal against Anthropic's own host, store the Workspace's ID in `WORKSPACE_ID`, store your key in `ANTHROPIC_API_KEY`, and run:

```bash
curl https://api.anthropic.com/v1/organizations/workspaces/$WORKSPACE_ID \
    -H 'anthropic-version: 2026-10-21' \
    -H "Authorization: Bearer $ANTHROPIC_API_KEY"
```

Two headers go with the request: one gives the version string `2026-10-21`, and the other supplies the key after the word `Bearer`. This command is the direct Claude API form of the Get Workspace endpoint.